**Q: This one is weird. I never set an API key myself, but Claude Code keeps saying "Invalid API key" in one project folder. Where would it even get one?**

Probably from your tooling. direnv, dotenv shell plugins, and IDE terminals can pull a stale key out of a `.env` file in the project and put it in your environment without you doing anything. Check from the same shell you launch Claude Code in:

```bash
env | grep ANTHROPIC
```

On PowerShell, use:

```powershell
Get-ChildItem Env:ANTHROPIC*
```

If `ANTHROPIC_API_KEY` shows up and you meant to use your subscription, unset it and run `/login`. The `/status` command confirms which credential Claude Code is actually using.